**Fewer file reads and automatic type errors in Claude Code**

Locating a definition by text search can mean a grep and then opening several candidate files, all of which uses tokens. In a typed language, Claude Code can do it in one "go to definition" call. It can also surface type errors right after an edit, with no compiler run, because installed language servers report them automatically. To get this precise symbol navigation, install a code intelligence plugin.